**Q: Sending the whole document with every single chunk sounds ruinously expensive. How does anyone afford this?**

Prompt caching is the answer given in the Claude Cookbook contextual retrieval guide (September 13, 2024). Contextual Embeddings need Claude to see the full document each time it writes context for a chunk, but the document is identical across those requests, so it can be cached and reused.

The guide processes all chunks from the same document sequentially. The request for the first chunk writes the full document to the cache, which costs a small premium. Requests for the subsequent chunks read the document from the cache at a discount on those tokens. The price of a cache read differs by model, so the size of the saving depends on which Claude model you use.